**Credentials for Zoom RTMS in Meetings/Webinars mode**

Subscribing to and authenticating with Zoom RTMS in Meetings/Webinars mode relies on a pair of values taken from the OAuth app credentials in Zoom Marketplace. The RTMS reference in the partner-built Zoom plugin for Claude, hosted in the anthropics/knowledge-work-plugins repository, marks that pair as required when a deployment runs in OAuth mode. In the `.env` file, the two values are stored under the keys `ZOOM_CLIENT_ID` and `ZOOM_CLIENT_SECRET`.